# How to move a stdio server from your editor into the MCP Inspector and debug it

This walkthrough assumes a Model Context Protocol server that is configured in Cursor and runs over stdio, meaning the MCP Inspector will spawn it as a process.

1. **Import the definition.** Go to the Servers screen and choose **Add Servers**. Cursor's config is parsed directly, so nothing is retyped. The same importer handles Claude Desktop, Cline and VS Code configs, along with a server's own MCP Registry `server.json`.

2. **Resolve any id clash.** The import merges into the active catalog, which is the server list that the Inspector can write to. When the catalog already holds a server with the same id, pick one of three outcomes: overwrite it, skip the incoming entry, or rename it.

3. **Connect, and read the Console if it fails.** The Inspector routes the server's `stderr` to the **Console** tab in the web UI. In the terminal UI (TUI), press `o` to reach the same tab. Most stdio servers report their problems on `stderr`, which makes this the first stop for a connection that fails without a visible reason.

4. **Try a different environment from the command line.** If the Console output points to a missing variable or a wrong directory, launch the server directly and supply both. Repeat `-e` once per variable, and set the working directory with `--cwd`:

```bash
mcp-inspector -e API_KEY=abc123 -e REGION=us-east-1 --cwd ~/projects/my-server \
  node build/index.js
```

In this command, `node build/index.js` is what the Inspector runs, inside `~/projects/my-server`, with `API_KEY` and `REGION` set.